In a level-design assistant for a game engine, conversations wander from terrain to lighting to physics. The current code replaces the tool list each time the topic shifts, and every replacement wipes out the prompt cache, since editing `tools` changes the very front of the prompt prefix. The developer worries that any on-demand loading scheme on the Claude API will cost the same.

The tool search tool avoids that cost. It is a server-side tool that lets Claude discover tools from a large library without all definitions being loaded into the context window. The schemas that Claude discovers are appended to the request rather than swapped in for existing ones, so the prompt cache is preserved. When a designer moves from sculpting hills to placing lamps, the lighting schemas are added on, and the developer can drop the code that rewrote the tool list.